Android-MCP, an MCP server for Android in the Claude marketplace, comes with pre-built tools for mobile automation. Under the heading "Rich Toolset for Mobile Automation," its listing says they cover gestures, keystrokes, capture, device state and more. Nine tools are named: Click, Snapshot, LongClick, Swipe, Type, Drag, Press, Notification and Wait.